A security analyst comparing tools for confining developer processes has a checklist: sites reached, files touched, local communication between processes, and alerts when a rule is broken.

Anthropic Sandbox Runtime (`srt`) lists four key capabilities that line up with those rows:

- Network restrictions control which hosts or domains can be accessed over HTTP/HTTPS and other protocols.
- Filesystem restrictions control which files and directories can be read or written.
- Unix socket restrictions control access to local IPC (inter-process communication) sockets.
- Violation monitoring, on macOS, taps into the system's sandbox violation log store for real-time alerts.

The last row needs a platform note on her checklist, because the README describes violation monitoring specifically for macOS. The first three rows limit what a process can do, while the fourth reports attempts to break those limits.